**`#each_streaming` (Anthropic Ruby SDK, beta tool runner)**

`#each_streaming` gives real-time updates from the Anthropic Ruby SDK's beta tool runner, the object from `client.beta.messages.tool_runner` that executes tools and continues the conversation automatically. It yields a stream to your block, so text and tool calls are visible as they happen. The block can iterate over the stream's events and then read the concatenated text with `accumulated_text`:

```ruby
runner.each_streaming do |stream|
  stream.each { |event| print(event.text) if event.respond_to?(:text) }
  puts "\nFinal: #{stream.accumulated_text}"
end
```